A solo developer runs a Python script that produces long technical ebooks. He wants the shortest change that makes a cut-off chapter carry on by itself, without handling tokens.

Resumable Messages, a beta on the Claude API, continues a paused response in later requests, and the Python SDK can drive it through `BetaAutoResumeMiddleware`:

```python
from anthropic import Anthropic, BetaAutoResumeMiddleware

client = Anthropic(middleware=[BetaAutoResumeMiddleware(max_resumes=3)])

with client.beta.messages.stream(
    model="claude-opus-5-6",
    max_tokens=32768,
    messages=[{"role": "user", "content": "Write a 20,000-word guide to SQL indexes."}],
) as stream:
    response = stream.get_final_message()

print(response.stop_details)
```

Here `max_resumes=3` limits each turn to three resuming requests. The call passes no `resumption` or `betas` argument, because the SDK enables the feature and sends the beta header for requests through `client.beta.messages`. `get_final_message()` gives him the combined output as one response. He should inspect `response.stop_details`, since the turn can be unfinished if it reaches the limit or gets no token.